**Did Rakuten stop at a pilot with Claude Code, or is it rolling it out more widely?**

Rakuten did not stop at the pilot stage. According to Anthropic's Rakuten case study, the pilot implementations of Claude Code were successful, and afterward Rakuten's leadership committed to scaling Claude Code access across the company's massive developer organization. Rakuten is a Japanese technology company with over 70 businesses spanning e-commerce, travel, fintech, digital content and communications, and the case study describes it as having thousands of developers serving millions of customers. The commitment is stated as a direction that leadership has set.